# The `update` Skill in Anthropic's Productivity Plugin

Anthropic's GitHub repository anthropics/knowledge-work-plugins includes a productivity plugin, designed primarily for Cowork, Anthropic's agentic desktop application, and also usable in Claude Code. The plugin keeps a markdown task list named `TASKS.md` and a workplace memory of the user's people, projects and terminology. Its `update` skill keeps both current by syncing tasks and refreshing memory from what the user is working on.

Four situations call for the skill. New assignments in a project tracker need to be pulled into `TASKS.md`. Stale or overdue tasks need triage. Tasks mention people or projects that memory does not know. Todos are buried in chat and email, and a comprehensive scan is needed to catch them.

The skill runs in one of two modes:

```bash
/productivity:update
/productivity:update --comprehensive
```

Without an argument, it runs in default mode, which syncs tasks from external tools, triages stale items and checks memory for gaps. Adding `--comprehensive` keeps everything in default mode and adds a deep scan of chat, email, calendar and docs, which is used to flag missed todos and suggest new memories.

Default mode is written as seven steps that Claude is told to follow. The first loads the current state. The second and third deal with the task list: syncing tasks from external sources, then triaging stale items. The fourth, fifth and sixth turn to memory: decoding tasks to find memory gaps, filling those gaps, and capturing enrichment, meaning extra context found in the tasks. The seventh is a report that summarizes what changed in tasks and in memory.